"Keep disabled" is the option that an existing Claude Enterprise organization selects to keep web search off. It is found in Organization settings > Capabilities, and it has to be selected before January 15, 2027. Anthropic's December 16, 2026 changelog entry gave that date as the day web search, which lets Claude search the web and read linked pages, would turn on for existing Enterprise organizations with no saved setting for it.